The "Privacy & Data Protection Practice Profile" is a template inside the cold-start-interview skill of the privacy-legal plugin (Privacy Counsel Plugin), which lives in Anthropic's claude-for-legal GitHub repository. The skill fills in the template from its interview with the user and writes the result to this path:

```
~/.claude/plugins/config/claude-for-legal/privacy-legal/CLAUDE.md
```

Users can edit the finished profile directly, or they can regenerate it by running the interview again:

```
/privacy-legal:cold-start-interview --redo
```